**`client.beta.files.with_streaming_response.download` (Python)**

`client.beta.files.with_streaming_response.download` fetches one agent output from a self-hosted Claude Managed Agents server through the preview Files API. In the Python SDK it is used as a context manager, takes the file's ID and `betas`, and yields content that `stream_to_file` writes to disk. Run it for each downloadable entry in the session's file list.

```python
client = Anthropic()
session_id = os.environ["SESSION_ID"]
betas = ["managed-agents-2026-04-01", "self-hosted-files-2026-12-09"]

for file in client.beta.files.list(scope_id=session_id, betas=betas):
    if file.downloadable:
        with client.beta.files.with_streaming_response.download(
            file.id, betas=betas
        ) as content:
            content.stream_to_file(file.id)
```